**Q: My entity profile schema requires an end date. Won't Claude just make one up when my documents don't give it?**

Give Claude a legitimate way to say the date is missing. The summarization prompt in the Claude Cookbook knowledge graph guide does two things to keep profiles grounded. It includes the line "Do not invent facts not supported by the excerpts", and it lets the time range hold "unknown" or "ongoing" as well as YYYY or YYYY-MM values. The `start` and `end` fields are typed as strings, so those words fit.

The guide's sample run, which used `claude-sonnet-5-5` on Wikipedia summaries about the Apollo program, shows both words in use. The Apollo program received the range "1960 – unknown", and its summary noted that the sources state no exact end date. John F. Kennedy Space Center received "1968 – ongoing".